**Criteria, weights and scores in one table**

Comparing several options becomes explicit when three things are written down together: the criteria that matter, a weight stating how heavily each criterion counts, and a score for each option. Put into a table, these show what lies behind a recommendation. AI Fluency for Scientists (beta), a course on Claude Academy, calls this table a decision model.